**Keeping labeled Microsoft 365 content away from Claude**

An organization on a Claude Enterprise plan that wants Claude not to read certain Microsoft 365 files and email can choose which Microsoft Purview sensitivity labels to block. Once a label is on that list, Claude won't read the content of files or messages carrying it, though only on a best-effort basis. Anthropic's changelog entry of November 18, 2026 introduced this capability as a public beta under the title "Block files and email from Claude by sensitivity label."